At a regional hospital, Sana writes reporting scripts in her terminal, and her colleague Idris sorts out scheduling work in the desktop app. Both want to use the models that require 30-day data retention, and both want that work to fall under the hospital's HIPAA agreement with Anthropic.

Those models are Anthropic's Covered Models, and the agreement is its Business Associate Agreement (BAA). On a HIPAA-ready Claude Enterprise plan, with the HIPAA configuration applied to Claude Code (local mode) and Claude Cowork (local mode), members can use Covered Models in both products under the BAA. Local mode means that the session runs on the member's own computer. The Primary Owner applies the configuration.

Sana has one exception to check. Claude Code can't use Covered Models while the organization has zero data retention (ZDR) for Claude Code, unless Anthropic has expressly authorized it for the organization.